**Q: My MCP servers all run in containers now, so a malicious one can't possibly do anything to my machine, right?**

That overstates it. A container around a local Model Context Protocol (MCP) server is not an impenetrable boundary. Its value is in what it takes away: the default access that a locally launched process has to your environment, your files and your keychain. The common attacks rely on precisely that access, so the container is well worth having even though it is imperfect. Keep the mounts limited to what each server needs, and if you want more protection, harden the container and add network controls so that the server cannot send out whatever it can still see.